While browsing the Claude marketplace, a newly hired marketing analyst comes across a connector with an unfamiliar vendor name. His manager asks him to find out what kind of product sits behind it and what sort of gatherings it is meant for.

The vendor is RainFocus. Its Claude marketplace listing describes RainFocus as "the enterprise platform for event marketing and management, powering large-scale conferences, trade shows, and field events." That wording is the listing's own description, so the analyst should report it as such. It answers both questions: the product category is event marketing and management for enterprises, and the three event types named are large-scale conferences, trade shows, and field events. The connector itself gives Claude access to the event data that an organization holds in RainFocus.